**`tool_reference` expansion: the API's job and the developer's**

A `tool_reference` block names a tool found by tool search, which Claude 4.5 and later models support:

```json
{ "type": "tool_reference", "tool_name": "get_weather" }
```

The Claude API automatically replaces it with the tool's full definition before showing it to Claude, and developers never perform that expansion. Their part is to supply all matching definitions in the `tools` parameter. For the block above, `tools` has to include the definition of `get_weather`.